Pick an access level for a shared Claude artifact by what the person needs to do. Making changes requires Editor, the top level. Leaving comments or downloading files that the artifact offers requires at least Commenter. Someone who only needs to open the artifact and read its comments can have the lowest level, but even that level allows exporting most shared docs as Word, PDF, Markdown, HTML, or plain text, including for people invited from outside your organization. That lowest level is Viewer.